# Worked example: reading one design against the binder-gauntlet conventions

The file `references/thresholds.md` in the binder-gauntlet skill (anthropics/life-sciences) directs Claude to apply literature thresholds as conventions rather than laws and to cite the paper behind each. The design values below are hypothetical.

**Interface pAE of 8, from AlphaFold2 (AF2) with target template plus initial guess.** Interface pAE is the predicted aligned error across the interface. The value passes the conventional mark, and the citation is Bennett et al. (Nat Commun 2023), who saw "sharp increases in success rates for designs with pAE_interaction < 10". Had the 8 come from a different predictor, the comparison would lack support, since the < 10 mark is calibrated for AF2 with initial guess and other predictors' PAE values have not been calibrated this way.

**DockQ of 0.62 between two models of the complex.** DockQ measures pose agreement (Basu & Wallner, PLoS One 2016; DockQ v2). A score of 0.62 clears ≥ 0.23 (acceptable) and ≥ 0.49 (medium) but misses ≥ 0.80 (high), so its CAPRI class is medium.

**Binder RMSD of 1.5 Å between predicted complex and design.** This lies in the ≈ 1–2 Å range that solved de novo complexes reach against their design models. The BindCraft BBF-14 complex came in at 1.7 Å (Pacesa et al. 2025), two co-crystals at 0.8 and 2.0 Å backbone RMSD (Gainza et al., Nature 2023), and five complexes at 0.6–2.5 Å (Cao et al., Nature 2022). Bennett's AF2 setup also reproduced five of five previously solved minibinder complexes to about 1–2 Å.

**A quantity with no listed threshold.** The instruction here is to report the value and compare it to controls or reference proteins.